Every few weeks, Ingrid, a platform engineer at a furniture retailer, spins up a hosted Elastic environment for a new team, adjusts it, limits which networks can reach it and eventually removes it. She would like to do that routine from Claude.

The skill for this is cloud-provisioning, part of the Elastic plugin for Claude. It provisions and operates Elastic Cloud infrastructure. The skill creates, connects to, updates and deletes Serverless projects, and it covers three project types: Elasticsearch, Observability and Security. It also manages traffic filters, including IP filters and AWS PrivateLink filters. Ingrid's cycle of creating, changing and deleting projects maps onto the project operations, and her network limits map onto the traffic filters. She can add the plugin from its listing at https://claude.com/marketplace/plugins/elastic.